To combine PagerDuty incidents, list them as `incident_reference` items in `source_incidents` and send the body to `PUT /incidents/{id}/merge`; they are merged into the incident named by `{id}`. Snoozing an incident for a number of seconds uses `{"duration":<seconds>}` on `POST /incidents/{id}/snooze`. Recording a status update note uses `{"note":{"content":"..."}}` on `POST /incidents/{id}/notes`, a path that also answers GET for reading notes. According to the pagerduty-api skill in Anthropic's claude-tag-plugins repository, the snooze and note POSTs each need a `From:` header.